What makes one spend limit distinct from another in Claude Enterprise? Two things do: the scope that the limit applies to, such as a single user, and the repeating window over which it is enforced. The Spend Limits API calls that window `period` and identifies each limit by the pair `(scope, period)`. Spend goes back to zero when the window rolls over, which under `monthly`, the sole supported value, happens on the first of every calendar month at 00:00 UTC. Parsing code should still tolerate unfamiliar values, because `period` is an open set.